**Q: I do most of my work in Claude Code. Where do I start if I want Wiley's Scholar Gateway there?**

Start in Claude, not in Claude Code. Scholar Gateway (Beta), Wiley's connector for peer-reviewed research papers, is connected in Claude first. Individual users go to Settings > Connectors, click "Connect" and authenticate with a Wiley account. On Team and Enterprise plans, organization owners add it under Admin settings > Connectors.

Next, sign in to Claude Code with the same Claude account. If Claude Code is signed in to a different account, switch with:

```
/login
```

Then restart Claude Code. Afterward, run `/mcp` to check that the connector is listed in the claude.ai section. A Wiley subscription that allows AI access is required.